**Q: We run a Slack help channel and want each new question to get its own conversation with Claude. Which Claude Tag setting does that?**

Set the channel's `reply_mode` to `thread` in the Claude Tag API (beta, Claude Enterprise only):

```json
{"type": "thread"}
```

In claude.ai, it appears as **Start a thread session for every top-level message**. Claude then starts a session in a thread under each new top-level message that a workspace member posts. Despite the name, some messages don't start a session. The mode also might not be available to your organization, and it's never available in code channels (channels started from another channel), channels shared with another organization or across workspaces, or channels in which Claude hasn't been used.